**`{"type": "completed"}` says nothing about success**

`completed` is a value of `result.type` on the `workflow_run.status_ended` event in Claude Managed Agents (beta):

```json
{"type": "completed"}
```

It states that the workflow, the agent-written program that runs many agents, finished running. Whether the work passed is a separate question. Work on the run's threads may have failed, or a thread may not have been created, and the result is the same. Failed work shows up in the events of each of the run's threads.